While preparing for the morning meeting, a production planner notices that the plant's joined data shows one count of downtime events and the raw file from the shop floor shows another. She asks which one the report will pick. The daily-production-report skill in the Claude for Manufacturing plugin picks neither.

The skill reads both kinds of input. The consolidated dataset, built by the `data-consolidate` skill, is the primary input because it carries the freshness picture and the classified key mismatches. The plan, output and downtime exports supply rows at their native grain, meaning the level of detail at which they were recorded. Where the dataset and an export disagree on a count, the skill tells Claude to report both figures and name which is which. Its stated reason is that a discrepancy "is a finding about the export, not a number to choose between."